**Can I use client-letter to tell my client what I think of her case and what she should do next? It's still a letter to a client, after all.**

No. The client-letter skill in the legal-clinic plugin of Anthropic's claude-for-legal repository excludes substantive advice. Its test looks at what the letter would say: if it would say "here's what I think about your case" or "here's what you should do," it is not routine correspondence. That content belongs to `/status client` or to a conversation with the professor first. The client-letter templates cover routine items only, namely appointment confirmations, document requests and brief status updates.